Gareth, a data engineer, works in a terminal on a remote build machine while his browser runs on his laptop. He signs in to a protected Model Context Protocol (MCP) server, but the redirect lands on the laptop and never reaches the process waiting on the build machine.

The MCP Inspector's command-line client (CLI) and terminal interface (TUI) receive the OAuth authorization code on a callback that must bind a loopback host, by default `http://127.0.0.1:6276/oauth/callback`. A non-loopback host is rejected, with no flag to override that, because the code arrives over plaintext `http`. With the browser on a different machine, Gareth has two options. He can forward the callback port to the browser's machine. Or he can complete the login in a web Inspector instead, where `--print-handoff` helps by printing a `portForwardCmd` for the web Inspector's ports.